A developer-experience lead at an insurance firm wants most engineers on a sensibly priced model, and he is deciding between forbidding the others and merely steering people. The Claude apps gateway, which runs between Claude Code and Claude on Google Cloud, lets administrators specify which models are available per identity provider (IdP) group. It enforces that allowlist server-side on every request. Model defaults are the steering option, and they can be used in addition to or instead of allowlists. Anthropic reported in its October 27, 2026 article on Claude Code costs that setting a model default works really well, because most people stick to the default and those who switch usually do so for a reason. He can use a default alone, an allowlist alone, or both.